**Q: I keep my Claude tool descriptions to one short line, since I figured domain rules don't belong there. Is that how Anthropic's examples do it?**

The Claude Cookbook tutorial on Programmatic Tool Calling (November 24, 2025) goes the other way: its descriptions state valid values and business rules explicitly.

The `get_team_members` description names the available departments: engineering, sales and marketing. The `get_expenses` description lists the categories 'travel', 'lodging', 'meals', 'software', 'equipment', 'conference', 'office' and 'internet', along with the statuses approved, pending and rejected. It also flags a rule:

```
IMPORTANT: Only expenses with status='approved' should be counted toward budget limits.
```

The `get_custom_budget` description adds that most employees have a standard $5,000 quarterly travel budget, while some have exceptions based on role requirements.